**What does "plan-validate-execute" mean in the context of Agent Skills for Claude?**

It is an authoring pattern for complex, open-ended tasks, where Claude can make mistakes. Instead of acting right away, Claude first writes out what it intends to do as a plan in a structured format. A script then checks that plan, and execution comes after the check. Laid out in full, the workflow has five stages: analyze → create plan file → validate plan → execute → verify. The plan file is a verifiable intermediate output, meaning something a script can test. Creating it and validating it are the two added steps that catch errors early, before the real work is carried out.